A parking-garage operator runs the same signage-text generator in two places: directly on Claude Platform and on Claude Platform on AWS. In the first, an admin stopped review by Anthropic's staff without touching storage. The developer expects to repeat that step on AWS.

The first change came from Enterprise Data Controls, in beta on Claude Platform. It lets an organization turn off Anthropic Human Review, the review of automated safety findings by a small Anthropic team, while staying on Anthropic-managed storage.

That route doesn't carry over. On Claude Platform on AWS, and also on Claude Models on Google Cloud (Anthropic managed), the only way to turn Anthropic Human Review off is to use Enterprise Frontier Safeguards (EFS), which allows an organization to bring its own storage and do its own review.